**The `number_line` block**

`number_line` is the block for a drawn number line in `differentiation.json`, the baseline file of Anthropic's k12-lesson-differentiation skill. It takes `min`, `max`, `ticks` and optional `marks`.

```
{type: number_line, min, max, ticks?, marks[]?}
```

Omitting `ticks` defaults to 10 evenly spaced segments. Setting `ticks: 0` draws a bare line with only the `min` and `max` end labels and no tick marks, which students partition themselves.